**What happens if someone approves my app for a Claude organization that I've already connected under a different profile?** Does the new link replace the old one?

**Answer:** The approval is refused instead, and the error is `user_profile_already_linked`. In Linked billing, the beta that bills Claude API requests to a customer's Claude organization, each organization can link to only one of your user profiles within a given app. A user profile is your own record for a customer.

Suppose Acme's organization is linked to profile A, and you send another Acme employee to approve for profile B. If that person selects the same organization, the refusal follows. Prevent it by asking how the customer's teams use Claude organizations, and use one profile for all teams that share an organization.